Six of the eight Anthropic SDKs for Claude Managed Agents (beta) install as a single package, and the other two add a second one. PHP does this in one Composer command that lists two packages, while Rust uses two Cargo commands, the second with a `--features` flag. The extra package is `guzzlehttp/guzzle:^7` next to `anthropic-ai/sdk` for PHP, and `tokio` next to `anthropic` for Rust.

PHP:

```bash
composer require "anthropic-ai/sdk" "guzzlehttp/guzzle:^7"
```

Rust:

```bash
cargo add anthropic
cargo add tokio --features macros,rt-multi-thread
```